**Q: Our low-balance email from Claude for government gives a percentage remaining. Are expired credits part of that math?**

No, they're left out. The spend-alert email, and the matching banner in the organization admin portal, state what percentage of credits is left without counting credits that expired. The percentage is included for organizations that can see the billing account's balance, meaning those that use self-managed seat tiers and either manage the account or are the only organization on it. Both alerts are triggered as the account's balance runs low and again when it runs out and requests are refused. To see how much expired unspent since credit was last added, check the "Used and expired" line on the Billing page.